**How long until a Claude IP allowlist edit reaches a running MCP tunnel in Claude Enterprise?**

Up to 24 hours. Anthropic checks the egress address when a tunnel client connects (and when setup runs), so a client with an open connection isn't affected at the moment you save the edit. The new list takes effect at that client's next connection, and the next connection happens within 24 hours.

This delay can hide a mistake. Suppose an Owner deletes a host's address by accident in the morning. The tunnel keeps working for a while, and the problem appears only at the next connection, when `tunnel-client` logs `HTTP 403 Forbidden`. When you see that error, look at allowlist edits from the past day.